Anthropic's advanced example for the beta browser toolset gathers the main parts of writing a driver into a single class, `MyBrowser`, in the Python and TypeScript SDKs. The class implements `navigate`, `screenshot` and `left_click`, plus `_browser_state` (`browserState` in TypeScript), the state report that no driver can omit. It runs under the tool runner with early start, which lets a call begin while Claude's response is still streaming. Its `backend` stands for a wrapper that you write around a library such as Playwright, and its URL policy is only an example.